**Worked example: a newsletter project built from a folder in Claude Cowork**

Maya, on a Pro plan, keeps newsletter drafts in a folder on her laptop and wants a classic Claude Cowork project, a workspace for related tasks, built around it.

She first updates Claude Desktop from claude.com/download, because Cowork projects need the latest version. When creating the project she selects "Use an existing folder" and picks the drafts folder as context. She then names the project "Newsletter," chooses where to save it on her computer, adds instructions, attaches one additional file, and clicks "Create."

Each part of the project has a job:

- **Instructions** hold her tone and formatting rules, which guide Claude on all tasks in the project. She includes a Google Drive link in them.
- **Context** starts with the local folder. She can also link a chat project or paste in a URL for Claude to reference.
- **Scheduled tasks** let her set up a recurring task that belongs to this project alone.
- **Memory** is what Claude remembers from her work within the project.

On her plan, Claude Desktop automatically moves folder-based projects into the Claude account. The name, description, and instructions go, Google Drive link included. Memory is on for her account, so a copy of the project's memory goes as well. Had the project been linked to a project in Claude, its description and instructions would have gone into that project instead.

Her drafts stay on the laptop, since the move neither uploads nor deletes folders and files. The sessions she ran earlier on that laptop remain listed under the project in Claude Desktop.